A tool that works through mathematical problems, or an agent that writes advanced code with a high degree of autonomy, calls for a highly capable Claude model at the start and efficiency tuning later. The same holds for scientific applications, complex reasoning, work that depends on nuanced understanding, and any application where a correct answer matters more than its cost. The model selection strategy on Claude Platform that matches these cases is the capability-first approach.